**Question:** For tomorrow's demo of our Claude Platform OAuth linked billing setup, I want to fire a request as a test customer, reload the User profiles page, and show the counter tick up. Will that work?

**Answer:** Don't count on it. The usage figures on the Claude Console's User profiles page (**Requests**, **Tokens** and **Your spend**) refresh about once an hour, and an individual request can take a few hours to appear. Reloading right after the call may show the same numbers as before.

Send your demo traffic several hours ahead if you want it visible on screen. Claude Platform OAuth is also a Beta Service, so its behavior can change during the beta.